`--sandbox` and `--no-sandbox` were flags of `claude remote-control`, the server mode of Claude Code's Remote Control feature for reaching local sessions from a phone or browser. They were removed in Claude Code v2.1.300. Passing either one now makes the server exit with an error instead of starting. To sandbox the sessions the server starts, turn on sandboxing in a settings file.